Devon writes data pipelines for a county transit office, and the office firewall blocks `api.anthropic.com`. Whenever he asked Claude in a Code session in Claude Desktop to read a library's online reference, the fetch failed, so he got used to copying the page text into the session by hand.

His office uses Claude for Government, and release 2026.09.08.1 fixed this failure. Web fetch in Claude Desktop's Code sessions had been failing on networks that block `api.anthropic.com`. With the fix, sessions no longer contacted that host before fetching a page.

The fix takes effect on Claude Desktop 1.37937.0 or later, and only after a restart. Devon should confirm that his app is at 1.37937.0 or above, update it if it is older, restart Claude Desktop, and then try the fetch again.